**We decide permissions ourselves. What do file operations look like to our policy service?**

*Our self-hosted Claude Managed Agents deployment uses an authorization service that we wrote. We're about to turn on the Files API, and I figured our existing rules would cover it.*

File operations have their own actions, which begin with `file:`, and your authorization service needs rules for them. Two of them are `file:get` and `file:attach`. Those are examples, so write rules for the `file:` actions as a group, not just for that pair.

For comparison, the role-based behavior on a self-hosted server gives administrators and the server API key every file, while `developer` and `user` roles reach their own uploads and the files of sessions that they can read. The Files API is in preview on self-hosted servers.